One changed field and two days were enough to extend a weekly sales briefing to a new group at Anthropic. The edit was needed because business development representatives, or BDRs, are linked to accounts through a different CRM relationship than account reps. Everything else in the duplicated prompt, including its structure and content rules, stayed the same. Customer success and alliance teams later got versions the same way from Adam Ward, who built the original digest with Claude Code.